A QA tester has Claude Code run a noisy integration script that prints long logs. Only part of the output makes it into the command's result, so he keeps copying the rest in by hand.

`BASH_MAX_OUTPUT_LENGTH` sets the maximum number of characters of bash output that Claude Code reads back into a command's result. The default is 30000 and the maximum is 150000. He raises it before starting a session:

```bash
export BASH_MAX_OUTPUT_LENGTH="100000"
claude
```

If nothing changes afterward, he should check whether the `bashOutputMaxChars` setting is configured. Claude Code ignores the environment variable whenever `bashOutputMaxChars` is set, so the variable has an effect only where that setting is absent.